To learn how to test a prompt for Claude, a developer can study Claude Academy lessons that walk through a typical evaluation workflow, the generation of test datasets, the eval run itself, and two kinds of grading, one model based and one code based. A five-minute quiz, the second of the course's eight, comes right after the code based grading lesson. These lessons form the "Prompt evaluation" module of "Building with the Claude API".